**Signed up for self-serve Claude Enterprise yesterday, chose ACH, and the plan still isn't active. Is something broken?**

Probably not. When an organization picks ACH bank transfer as its payment method for a self-serve Claude Enterprise plan, activation waits until Anthropic has received the payment, and that can take up to five business days. One day is well inside that window. Do check that the transfer was actually sent, because ACH here is push-based: your organization has to initiate it from your bank's interface, sending funds to Anthropic's virtual bank account number (VBAN). If nobody has started the transfer, the payment that triggers activation isn't on its way yet.